**The model limited to verified organizations**

Anthropic runs verification programs for organizations, and the Cyber Verification Program is one of them. A counterpart to Claude Fable 5.2, matching it in capabilities, is available on Claude Platform only to organizations verified this way. That model is Claude Mythos 5.2, with the ID `claude-mythos-5-2`. A team migrating from Claude Mythos 5.1 should first check that its organization can use the new model, and change the ID in code afterward.